An analyst wants new blockchain data for only a few of his firm's wallets in Tres Finance, but he doesn't remember how they were named when a colleague added them.

He doesn't have to recall them. When a user chooses specific wallets, the `tres-data-collection-commit` skill in the TRES Finance plugin for Claude Code tells Claude to fetch the wallet list from Tres so the user can pick from real options. It uses the GraphQL query `ListWalletsForCommit`:

```graphql
query ListWalletsForCommit {
  internalAccount {
    totalCount
    results {
      id
      name
      identifier
      parentPlatform
    }
  }
}
```

The query reads `internalAccount` and returns a `totalCount` plus, for each result, the `id`, `name`, `identifier` and `parentPlatform`. The analyst picks from the returned wallets, and their `id` values define which wallets the collection covers.